A game studio generates character dialogue through Claude Platform on AWS. Its runbook says that if the encryption key gets turned off, the people who manage keys should watch their inboxes. During a drill the key was disabled, and the email went to the technical director who had originally set up the organization.

The runbook describes the wrong platform. The studio uses a customer-managed key (CMEK), a key it holds in its own key management service and that Anthropic uses to encrypt its data. Enterprise Frontier Safeguards (beta) is one way to access CMEK. On Claude Platform on AWS, and likewise on Claude Models on Google Cloud (Anthropic managed), a revoked or disabled CMEK usually prompts an email to the person who completed the organization's setup. The members who can manage encryption keys are the usual recipients on Claude Platform otherwise.

The studio should name the setup person in its runbook.